**Q: Timing and position for the tool-batching reminder on Claude Fable 5.1?**

Position: the end of the current request, directly after the user message that carries the tool results. Timing: every time you send tool results back. The reminder is the sentence "First privately list what you need next; then request every item that doesn't depend on another's result in this one response."

Send it as a turn-scoped system message, which is a `role: "system"` entry in `messages` with `clear_at: "next_user_message"`. The Claude API clears earlier copies once a later user message exists, so Claude Fable 5.1 reads only the newest. The feature is in beta and requires the header `mid-conversation-system-clear-at-2026-08-21`. Each round gets a fresh copy, and the earlier copies remain in place, unchanged.